**Q: Beta MCP extension: OK to use for real, or will it shift under me?**

Real usage is welcome for a Model Context Protocol (MCP) extension in Beta, but the protocol isn't frozen. Any protocol change is still allowed at this stage. Breaking changes are expected to be rare, and they are documented when they happen. The Extension Maintainer approves them.

An extension enters Beta through an Extensions Track SEP, the type of MCP proposal used to move extensions into Beta and later into Stable. That places Beta between the two other lifecycle stages: Experimental extensions can change without notice or disappear, while Stable extensions change only with a new core protocol revision. If you adopt a Beta extension, follow its documented breaking changes.